A long cached conversation hits a refusal, and the request is sent again to a different Claude model. The developer wants the cache write billed once, not twice. If the beta client-side fallback middleware in a Claude SDK performs the retry, it takes care of this on the developer's behalf. If the retry is hand-written, as it is for direct HTTP calls or custom logic, the developer's code does the redeeming. In both cases the mechanism is fallback credit.